**Claude Code exiting at startup for every claude.ai sign-in**

If every claude.ai sign-in ends with Claude Code exiting at startup after the HIPAA settings example has been deployed, one documented cause is an organization ID that doesn't match. The sample file in the anthropics/claude-code repository carries a placeholder where the organization's ID belongs, and it has to be replaced before rollout. The key that holds this value is `forceLoginOrgUUID`.